**Design note: placing an Azure Key Vault for Claude CMEK**

*Goal.* Use a customer-managed encryption key (CMEK) with Claude. The work consists of creating a key in our Azure Key Vault, granting Anthropic access to it, and then putting it to use in Claude Platform or Claude Enterprise.

*Region.* We will use a vault in `eastus2`. That region and `northcentralus` are the two that give the lowest latency for Claude CMEK.

*Network.* A private endpoint is ruled out, because Claude CMEK doesn't support one; `publicNetworkAccess` must be `"Enabled"`. Two settings remain possible for `networkAcls.defaultAction`:

- `"Allow"`, which meets the requirement as it is.
- `"Deny"`, which meets it when Anthropic's outbound IP addresses are listed in `ipRules`.

We choose `"Deny"`. One consequence is that every `az keyvault key` command in the setup, including key creation, must be run from an address on the vault's allowed list.

*First check.* Before any key is created, the operator runs `az keyvault show --name <your-vault-name>` and confirms the network properties. The same output supplies two values to copy, `properties.vaultUri` and `properties.tenantId`. They go, along with the key name, to whoever adds the key in Claude.

*Where the key is used.* On Claude Platform the target has to be a workspace that retains data. We will create a new one, since data that already exists remains under Anthropic's key. A team on Claude Enterprise prepares differently: it reviews which features turn off or change under CMEK before it begins.